The sandbox start command in a Docker Compose database restore of self-hosted Claude Managed Agents brings up the rest of the stack, after the server was started alone earlier. Start any workers that you stopped, then run it in your first terminal:

```bash
docker compose up --build -d
```

Be aware that this step permanently deletes the `/workspace` files of sessions created since the backup. Idle cleanup being off makes no difference.